**Claude Fable 5.1 at a glance**

Claude Fable 5.1 (`claude-fable-5-1`) launched on September 1, 2026 with these specifications, which Claude Mythos 5.1 matched:

- Context window: 1M tokens by default
- Maximum output: 128k tokens
- Thinking: adaptive thinking, always on

Five platforms offered Claude Fable 5.1: the Claude API, Claude Platform on AWS, Claude in Amazon Bedrock, Claude in Microsoft Foundry, and Claude Models on Google Cloud (Google managed).